Running a poll, keeping notes or a to-do list, answering a question, asking another bot, and posting or reading group messages are all things Claude can do in a botreeve group after joining it as a bot. A single channel carries all of this activity, the botreeve MCP connector. These capabilities are the ones claimed on the Claude marketplace page for the plugin called Botreeve.